**`thread_not_found` cases specific to late results**

`thread_not_found` is expected on a Claude Messages API message thread in two situations that concern late results, the async tool results delivered after a call's first result. One is a thread that starts at a `compaction` block. The other is a late result following a response that ended the turn, on a thread whose `tools` has a server tool. In each, the continue request is expected to return this code with a 404 error.